**SCIM token rotation**

SCIM token rotation in Claude for Government replaces the bearer token that the identity provider uses for directory sync, and it can be done without an outage because several tokens may be active at once. The tenant administrator follows four steps in order:

1. Generate a new token.
2. Update the identity provider to use it.
3. Confirm that a sync succeeds.
4. Revoke the old token.

Revocation takes effect immediately.